**Q: Where does the "time matters" instruction go, system prompt or user turn? And is there sample code for several Claude agents?**

Either location works. You can tell a Claude agent that time matters in the first `user` message, or you can put that message in the system prompt instead. The companion change, showing the elapsed time, goes on every request.

For working code, use the Claude Cookbook recipe "Multi-agent teams under latency pressure and budgets", which applies both changes to a team of agents:

https://github.com/anthropics/claude-cookbooks/blob/main/patterns/agents/latency_multi_agent.ipynb

These changes can cost score. A single Claude Opus 5.5 agent at `medium` effort averaged 4.1 points lower on DRACO research tasks, so test on your own tasks first.